**How can I tell I'm looking at our AWS-backed organization in the Claude Console? And where's the user list that I need to be added to?**

Look at the bottom-left of the sidebar. After a sign-in from the AWS Console, an **Account managed by AWS** indicator appears there, and the Console is scoped to your Claude Platform on AWS organization. As for the user list, there isn't one to join: the **Members** page is not applicable on Claude Platform on AWS, because AWS IAM manages access. Your Claude Console user is provisioned just-in-time, meaning the platform creates it the first time you sign in from the AWS Console with an IAM role that holds `aws-external-anthropic:AssumeConsole`.